**Recovering Claude Office add-in history after an account switch**

Signing back in to the earlier account is the whole fix when a Windows user's Claude Office add-in history seems to vanish after an account switch. The add-in has simply been reading another storage bucket, because each Office account on a Windows PC has its own browser profile path. The `export-data` command of Anthropic's `claude-for-msft-365-install` plugin lists this case, Office on Windows signed into a different account, among the changes that move the add-in's data, and marks it as one that can be undone.